Web research, public salary data and user-provided context are what Claude is directed to rely on for pay benchmarks when no compensation data tool is connected. If such a connector is available (written as the placeholder `~~compensation data`), the direction changes to pulling verified benchmarks. Whichever route applies, Claude must state how fresh the data is and what limits its sources have. These rules belong to `/comp-analysis`, a skill in Anthropic's HR plugin.